# Field reference: structured values added in Claude Agent SDK for TypeScript 0.3.352 to 0.3.354

A host application can rely on these fields instead of interpreting display text.

| Field | Where it appears | Added in | What it tells you |
|---|---|---|---|
| `id` | Each category in `/context`'s structured usage | 0.3.352 | Finds a row without matching its display name |
| `code: 'SESSION_NOT_FOUND'` | Errors from `renameSession()`, `tagSession()`, `deleteSession()` | 0.3.352 | The session was not found |
| `openBlockers` (optional) | The TaskUpdate tool's `tool_use_result` | 0.3.353 | With agent teams on, the IDs of unfinished tasks blocking the task that was assigned or started |
| `tool_use_result` | The result of a subagent started by another subagent | 0.3.353 | Present on that nested result from this version |
| `stoppedByMessage` | Grep and Glob output | 0.3.354 | A new message stopped the search |

A check for a missing session needs no message parsing:

```ts
function isMissingSession(err: unknown): boolean {
  return (err as { code?: string } | null)?.code === 'SESSION_NOT_FOUND';
}
```

Two existing values changed meaning in the same releases, and code that branches on them deserves a second look. In Grep and Glob output, 0.3.354 made `timedOut` true for an interrupted search as well. In the account info, 0.3.352 changed `subscriptionType` for a subscription login whose plan is unknown: it had read "Claude API" and became "Claude subscription".